Dana, a platform engineer, has been cramming team names and cost-center codes into her agents' descriptions so she can tell who owns what. She would prefer proper labels that she can edit one at a time.

Deployments in Claude Managed Agents, which are configured agent instances, carry `metadata` for key-value strings. On the Update Deployment endpoint (`POST /v1/deployments/{deployment_id}`, beta header `managed-agents-2026-04-01`), `metadata` is a patch, unlike full-replacement fields such as `schedule`. A key set to a string is upserted, meaning added or overwritten, and a key set to null is deleted:

```json
{"metadata": {"team": "fulfillment", "old_owner": null}}
```

Omitting the field preserves the metadata. The stored set is limited to 16 keys, each up to 64 characters long, with values of up to 512 characters.